**Code review: setting a team-wide permission mode for Claude Code**

The pull request adds this to the project's `.claude/settings.json` with the description "everyone now starts in Accept edits":

```json
{
  "permissions": {
    "defaultMode": "acceptEdits"
  }
}
```

**Comment 1: VS Code users are not covered.** The Claude Code VS Code extension never reads this file, or `.claude/settings.local.json`, for the starting permission mode. Each of those developers can put this in their VS Code user or remote settings:

```json
{
  "claudeCode.initialPermissionMode": "acceptEdits"
}
```

The other accepted values are `default`, `manual`, `plan`, and `bypassPermissions`. Anyone who prefers Auto can't write `auto` here and should leave the setting unset, then pick **Auto** once in the mode indicator.

**Comment 2: the desktop app can override it.** The Claude desktop app reads the same settings files as the CLI and applies `defaultMode` to new local sessions. A mode chosen in its selector during a local session is remembered per folder and outranks the project's value, except Plan, which lasts one session. A `defaultMode` from `~/.claude/settings.json` or managed settings can still decide a new session, so check the mode before the first message.

**Comment 3: the mode is broader in the cloud.** Cloud sessions honor `defaultMode: "acceptEdits"` from settings, and in most of them Accept edits lets Claude run most shell commands as well as make most file edits without asking.

**Comment 4: JetBrains.** That plugin runs Claude Code in the IDE terminal, so those developers change modes with `Shift+Tab` or launch with `--permission-mode`.